**If-then rules for reaching and reading the EFS application**

Enterprise Frontier Safeguards (EFS) is a beta program that only approved companies can turn on. These rules cover applications in Anthropic's Verification Portal.

**Getting in**

- If you use Claude Platform, open https://portal.anthropic.com/programs/efs-application, sign in with your Console account and select the applying organization. Pick **Company or organization** if you create an account.
- If you use Claude Platform on AWS or Claude Models on Google Cloud (Anthropic managed), click **Open Verification Portal** on the Console's Grants or Programs page, https://platform.claude.com/settings/grants. Portal sign-in works only from the Console. Then click **Apply** on the **Enterprise Frontier Safeguards** card.
- In either case, click **Start application** next.
- If a button such as **Accept terms** or **Set up organizations** replaces the application, skip to Finish setup, because your company is eligible already.

**At submission**

- If the page says **In review**, the application went through. Return to it for the expected decision time and for anything to answer or try again.
- If a message says that the organization isn't eligible yet, expect no decision. The portal never sent the application.

**At the decision**

- If you see **You're approved** with **Set up organizations**, the EFS terms are closed to your company, and **Contact support** is the step for EFS. The data retention exemption, which allows supported Covered Models (models that require retention) under Legacy zero data retention, remains obtainable in Finish setup where Legacy zero data retention applies.
- If you see **Not eligible yet** along with a time for reapplying, wait for it and use **Apply again**. Without such a time, use **Contact support**.